Claude Science in Claude (beta) removes the separate app that admins used to manage, and members use it where they do their other Claude work. Some settings from the standalone app don't carry over, so an admin should review the organization's Claude settings before turning it on. Features such as searching scientific databases and connecting to remote compute may not be available to every organization. Organizations with zero data retention for Claude Code follow separate steps in place of the **Chat and Cowork unified** and **Set up** steps, while those with HIPAA compliance enabled begin with their own steps.